**TypeScript Agent SDK: how do I run one specific skill and print its output?**

Send the skill's name with a leading slash as the prompt to `query()` from `@anthropic-ai/claude-agent-sdk`, then pick out the successful result message. This example dispatches a skill named `security-check`, defined in `.claude/skills/security-check/SKILL.md`:

```typescript
import { query } from "@anthropic-ai/claude-agent-sdk";

for await (const message of query({
  prompt: "/security-check",
  options: { maxTurns: 10 }
})) {
  if (message.type === "result" && message.subtype === "success") {
    console.log(message.result);
  }
}
```

Because `query()` yields a stream of messages, the loop checks each one. The text you want is in `message.result`, and you read it when `message.type` is `"result"` and `message.subtype` is `"success"`. Dispatching this way in the TypeScript Claude Agent SDK means you don't depend on Claude matching a request to the skill's description.